Siobhan's team uses Claude Code through Amazon Bedrock. She has two questions after updating: whether a command that friends on other setups mention works for her, and how the pull request indicator at the bottom of the prompt gets its data.

Claude Code 2.1.251 answers both. It made `/radio` available on Bedrock, Vertex AI, Foundry, and Claude Platform on AWS, and also when telemetry is disabled. Siobhan can run it.

The indicator is the footer PR badge. On Bedrock, Vertex, and Foundry, and when telemetry is off, version 2.1.251 changed the badge to call the GitHub API directly in place of `gh pr view`. It does so via `gh auth token`, `GH_TOKEN`, or `GITHUB_TOKEN`. If the badge misbehaves on her machine, those three are the token routes to check.